A Claude Code session that stopped while isolated in its worktree, without you exiting it, goes back into that same worktree when resumed, and its isolation from the main checkout stays on. The Agent SDK, interactive resumes, and non-interactive `-p` runs using `--resume` or `--continue` all behave this way. Re-entry depends on the worktree passing Claude Code's check that it remains a separate checkout. In this situation the resume command doesn't need the `--worktree` flag.